**Q: I've built plenty of regular tool-use agents. With programmatic tool calling, is there a separate channel for sending results to the container? And does the model end up reading those big payloads anyway?**

There is no separate channel. Programmatic tool calling (PTC) lets code that Claude writes call your tools from a code execution container. In the Claude Cookbook's Python tutorial of November 24, 2025 (beta Messages API, `advanced-tool-use-2025-11-20`), results go back through the Claude API in one shape for both kinds of call:

```python
{
    "type": "tool_result",
    "tool_use_id": tool_use_id,
    "content": content,
}
```

The difference lies in who receives the result. When the call's `caller` type is `"direct"`, meaning the model invoked the tool, the model sees the result. When the type is `"code_execution_20250825"`, only the code execution container sees it.